Tom supports a parks department whose Windows PCs still carry Claude Desktop from an old `.exe` installer. As the department prepares for Claude for Government, staff expect to hand Claude multi-step work and have it analyze their files, and Tom wonders whether the existing installs will do.

They will not. Two features depend on how the app was installed: Cowork, the agentic workspace in Claude Desktop, and Advanced file analysis in Chat. On Windows, both are available only when Claude Desktop comes from the `.msix` package, so the legacy `.exe` installs lack them. Tom needs to replace those installs, and he should do so with a current version of the `.msix`, not an older copy that happens to be saved on his file share.